Three new analysts start on Monday at a logistics firm, and their manager has asked Oleksandr, the systems administrator, to put them in the forecasting team's area of the firm's Anthropic organization and send back a list of who is in it.

Both jobs belong to the workspace members resource of the Anthropic Python SDK. `client.organization.workspaces.members.add(workspace_id, **params)` adds a member to a workspace by sending POST /v1/organizations/workspaces/{workspace_id}/members, and it returns a `WorkspaceMember`. For the manager's list, `client.organization.workspaces.members.list(workspace_id, **params)` sends a GET to the same path and returns `SyncPage[WorkspaceMember]`. Each method takes the workspace's ID as its first argument.

```python
# client is the SDK client; new_hires holds one dict of request parameters per person
for params in new_hires:
    member = client.organization.workspaces.members.add(workspace_id, **params)

members = client.organization.workspaces.members.list(workspace_id)
```